**Briefing: the Gong plugin for Claude**

Gong has a plugin in the Claude marketplace, listed at claude.com/marketplace/plugins/gong. Its purpose, as the listing describes it, is to bring "deep revenue insights" into the workflows that teams run in Claude. The information behind those insights comes from Gong AI OS data.

*What it is said to help with.* The listing names three kinds of activity. Teams can ask questions, they can generate briefs, and they can surface particular kinds of information from Gong AI OS data. Four such kinds are named:

- risks
- objections
- next steps
- stakeholder context

*What it provides.* The plugin comes with three tools, each identified by a name written in lowercase with an underscore:

- `ask_account`
- `ask_deal`
- `generate_brief`

Two of the three names begin with `ask_`, one ending in "account" and the other in "deal," which echoes the listing's mention of asking questions. The third, `generate_brief`, shares its wording with the listing's mention of generating briefs.

*Whose claims these are.* The description of what the plugin helps teams do is the marketplace listing's own account of the Gong plugin.